Workload Identity Federation (WIF) accepts more than one kind of identity source for the Claude API. One is the SPIFFE JWT-SVID, a signed JSON Web Token that carries a workload's SPIFFE ID; Anthropic federates with any SPIFFE implementation that emits OIDC-compatible JWT-SVIDs. Other supported sources include Okta service application identities and projected service account tokens from self-managed Kubernetes clusters. In each case WIF authenticates the workload with a short-lived identity token from your own identity provider.